**Turning a raw sales export into a usable workbook**

Every Monday, Kwame, who manages a bicycle shop, downloads a sales export into Excel. He spends an hour writing totals, fixing number formats, summarizing sales by product line, and drawing a chart for the owner. Looking up formula syntax online slows him down further.

Claude for Excel suits this job. It is the Excel add-in in Claude for M365, a set of Claude-powered add-ins that work inside Microsoft 365 apps. Claude for Excel can both read and write cells, formulas, formatting, pivot tables, and charts, so it changes the workbook itself. With the export open, Kwame can ask Claude to add a formula column for margin, format the amounts consistently, build a pivot table by product line, and create a chart of weekly sales. He can also ask it to read an existing formula and tell him what it does.